**Sending reminders and new instructions without editing history**

*I need to nudge Claude Fable 5.1 every turn and occasionally change its instructions. How, without invalidating its earlier thinking?*

Append instead of editing, because the Claude API's prefix check fails a thinking block when anything before it changes. Send each reminder as a turn-scoped system message, which the API clears once a later user message exists. This is a beta that requires the header `mid-conversation-system-clear-at-2026-08-21`. In Python:

```python
messages.append(
    {"role": "system", "content": "Keep replies brief.", "clear_at": "next_user_message"}
)
```

Leave the older copies in the array unchanged. For a change of instructions or tools, send a mid-conversation system message and keep the `system` and `tools` fields as they were.